Search Console Skills, a Claude marketplace plugin made by Automations.app, is described on its listing as "12 advanced Search Console SEO operations skills". SEO stands for search engine optimization. The listing names nine areas that the skills address: content decay, search demand, CTR (click-through rate) experiments, competing URLs, localization, brand strategy, migrations, structured data and decision logs.